Months from now, someone at a vineyard group may wonder why one workspace still keeps prompts. The cause would be a shortcut taken today: the developer of a staff harvest-log assistant wants a model that requires data retention (a Covered Model) before Anthropic finishes reviewing the company's application.

The application is for Enterprise Frontier Safeguards (EFS, in beta). The organization has Legacy zero data retention (Legacy ZDR) but no data retention exemption yet, so it can use Covered Models only with data retention. The way to do that is to turn on 30-day retention for a workspace, where Anthropic retains prompts and responses.

Approval doesn't reset the setting. It stays on until someone changes it on the Claude Console's Data retention page, https://platform.claude.com/data-controls/retention, so the developer adds that change to the post-approval checklist.